**Error: "Malformed anthropic-allowed-org-ids headers"**

"Malformed anthropic-allowed-org-ids headers" is a 400 error from Tenant Restrictions, Claude's network-level access control for Enterprise plans and Console organizations. It has three possible causes: the `;n=K` value, which declares the total number of allowlist header lines, is invalid; a declared continuation slot is missing or an extra one is present; or the whole allowlist holds more than 500 organization UUIDs.